**Why a new Code session opened in a different mode**

Dev, a backend developer, updates Claude Desktop and starts a fresh Code session on Claude Sonnet 4.6. It opens in Auto mode, one of Code's permission modes, although he didn't choose it. A colleague on Claude Opus 4.6 sees the same thing, and they ask their administrator what changed.

From Claude Desktop v20.24353.0 (2027-01-05), new Code sessions on Claude Opus 4.6 and Sonnet 4.6 also started in Auto mode. The managed configuration key that governs this is `autoModeEnabled`, and the behavior holds unless that key is `false`. Leaving it unset is therefore not enough to avoid the new start mode.

The administrator has two choices. She can leave the configuration alone, so new sessions on these two models begin in Auto mode, or she can set `autoModeEnabled` to `false` so that they don't.